Outside business activity review at Anthropic, the conflict-of-interest check for employees who want to consult or join a nonprofit board, once required reviewers to follow up with employees over multiple rounds to surface details. In the current workflow, Claude reads the request form, asks for more information if needed, and proposes an outcome. The recommendation lands in the legal team's queue with the analysis already completed.